`/comps` is a slash command in Anthropic's GitHub repository anthropics/financial-services. It belongs to the financial-analysis vertical plugin and is defined in `plugins/vertical-plugins/financial-analysis/commands/comps.md`. The command builds an institutional-grade comparable company analysis that combines operating metrics, valuation multiples and statistical benchmarking. Its argument is a company name or ticker, as the file's front matter shows:

```
---
description: Build a comparable company analysis with trading multiples
argument-hint: "[company name or ticker]"
---
```